Sven, a support engineer at a travel-booking company, is writing a history viewer for the things his agent remembers on Amazon Bedrock. One pane should show the recorded revisions in a container, and clicking a row should open that revision alone.

In the beta Memory Stores API of Claude Managed Agents for Amazon Bedrock, the container is a memory store and the resources he wants are memory versions. Two GET requests cover the viewer. The first lists memory versions, and the second retrieves one by its ID:

```
GET /anthropic/v1/memory_stores/{memory_store_id}/memory_versions
GET /anthropic/v1/memory_stores/{memory_store_id}/memory_versions/{memory_version_id}
```

The `memory_versions` segment comes directly after the store's ID, so neither path contains a memory ID. Sven fills the pane from the first request and sends the second, with a `memory_version_id`, when a row is clicked.